**Q: When my Claude Code workflow fans out to a bunch of agents, they don't all seem to start at the same instant. Is that deliberate, and can I switch it off?**

It is deliberate. Claude Code 2.1.229 (August 12, 2026) made workflow fan-outs stagger sibling agents that share the same prompt prefix. The point is cost: agents that start later read the cached prompt prefix instead of paying for it again.

To disable the stagger, set this environment variable:

```
CLAUDE_CODE_WORKFLOW_PREFIX_STAGGER_MS=0
```

Turning it off gives up the spacing that lets later same-prefix siblings read the prefix from the cache.